A platform lead sees more code changes each week, many written by agents, and cannot get a human security reviewer onto all of them. The fifth project in Anthropic's "Seven security projects for defenders to start now" (December 18, 2026) is to make an agent's security review mandatory on every pull request. That includes pull requests that other agents write, and it covers infrastructure as code and pipeline configuration. The post lays out an order: run the review in advisory mode on a few repositories, tune it until developers trust the findings, then make it a required check with a logged path for exceptions. As a first step, the lead can take the last 10 vulnerabilities found in the company's own code and run an agent's review against the pull requests that introduced them. The number caught shows how much work a required review could have prevented.